"Zürich" shows up twice in the list of store labels that a watch retailer uses on its Claude projects, and on screen the two entries look identical. The developer's script also sends the label name as `Store`, although it was set up as `store`.

Both problems come from how the Claude Admin API compares project tags, a beta feature (header `ce-project-tags-2026-10-09`) where each tag is a tag key with a value. A name sent in `tags` has to match the tag key's `key` exactly, case included, so `Store` doesn't match `store`. Values get the same comparison, which makes `Zürich` and `zürich` different. Identical text written in two Unicode forms also counts as two values, and that explains the lookalike pair.

The script should copy names from `GET /project_tag_keys`, under `https://api.anthropic.com/v1/organizations/apps`, and convert every value to one Unicode form before sending it.